# The final sign-in import on the Claude Enterprise cutoff date

Sign-in import is one of the ways a user copies claude.ai history into Claude Desktop on 3P, the desktop app running on a third-party provider such as Amazon Bedrock or Microsoft Foundry. It needs claude.ai. On the cutoff date of a move from Claude Enterprise, users therefore finish their work in claude.ai and run the import one last time before the network blocks claude.ai. Admins keep their own access past the cutoff date, because the final exports and the removal of users still have to be done.